General prompting techniques in Anthropic's "Prompting best practices" come in two kinds. A technique that names no model applies to current Claude models, which include Claude 4.6 and later models and Claude Haiku 4.5. A technique that names a specific model is the exception and should be treated as measured on that model. Before using such a technique with a different model, test it against your own evaluations.